**Fields of a Claude API error body**

A Claude API error body has `error.type`, `error.message` and `error.details`, according to the rules that the Claude SDKs share. Inside the details, `error.details.error_code` names the specific failure. Every SDK error for an API response exposes all four, whichever class it is. Anthropic records this in the CLAUDE.md contributor file of the anthropic-sdk-rust repository.